**High versus low effort notch in one measured Claude family**

The high effort notch scored below the low notch on single-run screens in one measured Claude model family. The difference fell inside the measured noise band of about ±6, so the correct reading is a tie and not a win for low effort. Token use was not tied: high effort consumed 1.7× the tokens. The result shows that the effort setting can raise spending with no measurable quality return. It covers one family and single runs, so re-measure on your own eval.